**OK, I stubbed out the database-write tool for my Claude agent's eval. Now no record ever gets written, so what is left to score?**

Score the model's tool calls and its response text. When tools are stubbed because running them wouldn't be safe or reproducible, the downstream effect never happens, so grading moves to what the model did: the calls it made to the write tool and what it said to the user.

The stubs can also replay canned tool results, meaning prepared responses returned in place of the real tool's output. Replaying them is optional. This setup is a fallback for tools with real-world side effects or with dependencies on live external state that has since changed. Wherever a real run is safe and reproducible, measure real outcomes through the real entry point.